A client secret is one of two credentials available to a confidential client in signing in with Claude (beta); a signed JWT is the other. To get one, open the app's **Client authentication** tab in the Claude Console, click **Create client secret**, and follow the prompts. The value is displayed only once, so copy it right then. Its place is on your back end, never in your source code.